**`notifications/elicitation/complete` (MCP SEP-1036)**

`notifications/elicitation/complete` is a server-to-client notification announcing that an out-of-band interaction started by URL mode elicitation has finished. Model Context Protocol proposal SEP-1036 (created 2025-07-22, Final, preserved as a historical record) says servers SHOULD send it, so that clients can react programmatically where appropriate. Its `params` carry the identifier of the elicitation that ended:

```json
{
  "jsonrpc": "2.0",
  "method": "notifications/elicitation/complete",
  "params": {
    "elicitationId": "550e8400-e29b-41d4-a716-446655440000"
  }
}
```